Nimble, a web search and extraction connector in the Claude marketplace, offers five focus modes: shopping, social, news, geo and general. A focus mode tunes sourcing and extraction for a given domain. According to Nimble's listing on claude.com, the result is that agents get task-ready data without extra LLM parsing calls.